Suppose a Python program prints Claude API output as it streams and should deal with just one kind of in-stream error, letting the others propagate. With the latest SDK, a `try` encloses both the `with` block and the text loop. One `except anthropic.APIStatusError as e` branch then tests `e.type == "overloaded_error"`, and its `else` re-raises whatever doesn't match.

```python
client = anthropic.Anthropic()

try:
    with client.messages.stream(
        model="claude-opus-5-6",
        max_tokens=1024,
        messages=[{"role": "user", "content": "Describe a lighthouse."}],
    ) as stream:
        for text in stream.text_stream:
            print(text, end="", flush=True)
except anthropic.APIStatusError as e:
    if e.type == "overloaded_error":
        print("\nStopped by overload:", e.api_message)
    else:
        raise
```